**Why am I seeing two different compaction betas?**

*I've come across `compact-2026-01-12` and `compact-2026-09-04` while building on the Claude tool runner. Is one simply the newer version? And can I still stream?*

They enable two different ways to compact, and the SDK tool runner (beta) supports both, along with streaming.

- **Server-side compaction** uses the beta `compact-2026-01-12`. You add a `compact_20260112` edit in `context_management`.
- **Compaction when you choose** uses the beta `compact-2026-09-04`. You call `compact_before_next_turn()` (Python `anthropic` 1.7.0 and later) or `compactBeforeNextTurn()` (`@anthropic-ai/sdk` 0.127.0 and later).

Pick by whether you want to decide the timing. For the second option, check supported models and platforms under Availability at `https://platform.claude.com/docs/en/build-with-claude/compaction-on-demand`.